**I'm new to this. Can I call the project tags endpoint without an ID to get all my projects, and then loop over them?**

That won't work, because the project tags endpoints of the Claude Admin API don't list projects. Get Project Tags works on one project at a time and takes a single path parameter, `claude_project_id`, a string holding the project's ID:

```
GET /v1/organizations/apps/projects/{claude_project_id}/tags
```

You need to find the project's ID some other way before you call it. Once you have the ID, treat it as an opaque string: pass it along exactly as you got it, without parsing it or relying on its format. These endpoints are in beta for eligible Claude Enterprise organizations.